A nightly export at an agricultural cooperative gathers data from every member organization and includes a roster of people and pending invitations. Its aging credential carries the scope `read:org_audit`. The developer wants a successor issued under Centralized Management, at https://admin.claude.com/api-keys, without losing any part of the export.

The replacement key takes four scopes in place of `read:org_audit`:

- `read:compliance_activities`
- `read:compliance_user_data`
- `read:compliance_org_data`
- `read:rbac_groups`

The roster needs more than those four. To read members, invites, or custom roles, the developer also needs a `read:members` key created in each organization. The export ends up with one cross-organization key plus one `read:members` key per organization.

The parent organization must be enrolled in Centralized Management and include a Claude Enterprise organization for the new key to be created. The developer switches the export over, checks that its calls succeed, and only then has the old key deleted.